A sales-assisted Claude Enterprise plan is set up by contacting Anthropic's Sales team at claude.com/contact-sales. It is the right route when an organization needs invoicing, dedicated customer success management, or payment in a currency other than USD. Any one of these three needs is a reason to reach out to Sales instead of buying the self-serve plan online. The sales-assisted plan has a 50-seat minimum, and its features and seat pricing match the self-serve plan.